The cookbook-audit skill is defined in the file `.claude/skills/cookbook-audit/SKILL.md` of the anthropics/claude-cookbooks repository on GitHub. It audits an Anthropic Cookbook notebook against a rubric. Its description states when it applies:

```
name: cookbook-audit
description: Audit an Anthropic Cookbook notebook based on a rubric. Use whenever a notebook review or audit is requested.
```

An audit run with this skill yields two things: a score based on the scoring guidelines, and recommendations for improving the cookbook.